**Four paid rounds into optimizing a system prompt for a Claude API ticket classifier, and we still can't say whether anything helped. The grader and harness were audited beforehand. What did we skip?**

Probably the check on resolution. An eval can have sound task design, harness, metrics and grader, yet be too coarse to see the effect you are looking for. In that state it is useless for your decision even though nothing in it is broken.

Ask "can this eval detect the change we want?" at two moments: before the first full pass, and again before round 1 of a hillclimb (the loop of changing the prompt, re-scoring and keeping what improves). Finding out after several paid rounds, as you did, is the expensive way.